**Weird timing: I'm in San Francisco, and an attestation stopped counting in our Compliance API Security posture results the afternoon before its end date. Bug?**

That is the expected cutoff. An attestation is not in effect from 00:00 UTC on its end date, and that moment falls on the previous afternoon in Pacific time.

The date is not the only trigger. On an automatic control, an attestation is also out of effect while the value that the check reads differs from the one it was saved on.

The response contains no end date, so `state` decides whether a shown attestation counts: `in_force` or `null` means in effect, and `review_due` means the end date has come. If you want the date itself, an end date that was saved is the `review_date` of the attestation activity.